**Q: My roadmap has a line item reading "fine-tune Claude on our product manuals via the API." Can I schedule that for next sprint?**

Hold off on scheduling it, because the Claude API does not currently offer fine-tuning. Fine-tuning is the further training of a pretrained language model on additional data, such as your manuals, and it isn't something you can start through the API at present. If you're interested in exploring the option, the route is to ask your Anthropic contact. Keep in mind as well that Claude isn't a bare language model: it has already been fine-tuned to be a helpful assistant.